A developer who tightens the output cap on Claude API requests to shrink a bill may end up paying for work that gets thrown away: turns that needed the space are discarded but still charged. The model does not economize, since the cap is hidden from it. Reducing effort (how much thinking, tool calling, and self-verification the model does) is the better route, as the model can see that setting. The hidden per-response cap in question is `max_tokens`.